A parks department has synced its "Rangers" directory group over SCIM, and the tenant administrator wants the whole group placed in the Field Operations organization.

In Claude for Government, she does this on the Identity and access page by adding a provisioning rule, which matches a synced directory group and places its members in an organization. She picks the group from the synced list, chooses Field Operations, and clicks **Add rule**.

The rule has side effects and gaps. A ranger who already has an account in another organization can be moved by it, unless that person is a Primary Owner. An account that is in no organization, such as an administrator added by email address, isn't placed. People on a domain that the tenant hasn't verified aren't placed either, and people whose mapped seat tier has no free seats wait for one.